**Briefing: Rubrik Code Guardian for security and engineering leads**

**What it is.** The Claude Marketplace lists Rubrik Code Guardian under the label "AI Code Security | Powered by Claude". It is a service for security and engineering teams. The listing frames its job as locating the vulnerabilities that attackers would actually exploit, so that a team can deal first with the attack paths that matter. An attack path is a set of weaknesses that connect into a way of reaching an organization's systems.

**Setting priorities.** Among the features listed is ranked findings. Issues that have been confirmed receive a score using CVSS (the Common Vulnerability Scoring System, a scale for rating the severity of vulnerabilities). According to the listing, this scoring tells a team which fixes come first.

**Moving to fixes.** A second feature, remediation tickets, covers a narrower group of findings. Ranked findings applies to confirmed issues, while the ticket feature is described for issues that are both confirmed and critical. Those can be converted into tracked tickets, which the listing says lets fixes advance without manual copying.

**Purchasing.** Organizations can obtain Rubrik Code Guardian through the Claude Marketplace. One condition affects how the purchase can be funded: a customer that already holds an Anthropic commitment is able to apply it to this product.